**What should usage analytics capture during an AI pilot?**

Every AI interaction, according to Anthropic's Enterprise AI Transformation Guide. Usage analytics here means tracking how people actually work with the AI tool, and the guide recommends deploying them during the pilot to record four things: the time spent, the features accessed, the tasks completed, and the error rates encountered. This advice belongs to what the guide calls measurement discipline, which aims to make a pilot's impact and adoption easier to measure. It sits beside the guide's recommendation to automate data collection wherever possible, which improves accuracy and reduces manual reporting.